**More pixels means a better computer use agent, right? I planned to run the display at 4K.**

Going that high works against you. With Claude's computer use tool, resolutions above 1920x1080 should be avoided to prevent performance issues. The recommended sizes depend on what Claude will operate:

- **General desktop tasks:** 1024x768 or 1280x720
- **Web applications:** 1280x800 or 1366x768

An agent that moves files between desktop programs could run at 1280x720, for example, while one that works in a web dashboard suits 1366x768. Should you use a higher resolution anyway, verify that coordinates are scaled accurately, since Claude returns positions relative to the screenshots you send it and those may be smaller than the real display.